**Questions and answers on how Crunched is built**

*What is Crunched?*
It is an AI Excel analyst built on Claude for the top 1% of Excel power users. It serves investment banks, private equity and investment firms, and management consultancies.

*Why Claude?*
Crunched required a model that could work with workbooks of 50+ tabs and thousands of formulas and stay accurate on DCF (discounted cash flow) and LBO (leveraged buyout) modeling. After evaluating multiple LLMs, it chose Claude for speed, quantitative accuracy and reliable performance on complex, multi-step financial modeling workflows.

*How does it cope with very large workbooks?*
Crunched built its own context searching and management system before Claude Sonnet 4.5. This system, the company's core differentiator, gathers precisely the right information for each task, which enables accurate operations whatever the workbook's size.

*What did Claude Sonnet 4.5 change?*
According to Anthropic's case study, the model's parallel tool calling let the system collect context from several workbook locations at once. Its extended context window reduced the risk of missing critical dependencies by letting more information be processed together, and its low latency supported real-time iteration. Co-founder Michael Sakowski called it "the best booster of our context searching system."

*What finance knowledge does Crunched add?*
On top of Claude, it layers financial and Excel-specific knowledge, including proprietary logic and a dedicated system for detecting finance-specific errors. The case study says generalist Excel AI tools wouldn't catch these errors. Its examples are the logic of net working capital estimations, missing add-backs in cashflow calculations and revenue assumptions mislinked across tabs.